**Q: In riv2025-long-horizon-coding-agent-demo, my understanding is that the runtime is the environment and a session is one run inside it. Correct?**

That's right. The AgentCore Runtime is the AWS-managed container environment, and it holds the Docker image and the environment variables. It is identified by a runtime ID, which you set as `AGENT_RUNTIME_ID` in `Makefile.local`.

A session is a separate invocation of that runtime and a single agent run. One session builds one GitHub issue. Each has a 33-character session ID and lives for up to 8 hours. The demo tracks the session in AWS SSM Parameter Store at `/claude-code/session-id`. The repository was built for AWS re:Invent 2025 and is archived.